# Reference card: the standard Anthropic client on `bedrock-mantle`, language by language

Claude in Amazon Bedrock serves the Messages API on the `bedrock-mantle` endpoint. A developer who holds an Amazon Bedrock bearer token can call that endpoint with the SDK's ordinary client by changing two settings. The base URL becomes `https://bedrock-mantle.{region}.api.aws/anthropic`, with an AWS region such as `us-east-1` in place of `{region}`, and the bearer token goes where an API key normally would.

The values are the same in every language, but the names that carry them differ:

| Language | Standard client | Base URL option | Option that takes the token |
| --- | --- | --- | --- |
| Python | `Anthropic` | `base_url` | `api_key` |
| TypeScript | `Anthropic` | `baseURL` | `apiKey` |
| Go | `anthropic.NewClient()` | `option.WithBaseURL()` | `option.WithAPIKey()` |
| Java | `AnthropicOkHttpClient.builder()` | `.baseUrl()` | `.apiKey()` |
| C# | `AnthropicClient` | `BaseUrl` | `ApiKey` |
| PHP | `Anthropic\Client` | `baseUrl` | `apiKey` |
| Ruby | `Anthropic::Client` | `base_url` | `api_key` |
| Rust | `Client::builder()` | `.base_url()` | `.api_key()` |

Capitalization is easy to get wrong when copying between languages. TypeScript and PHP share `apiKey`, yet TypeScript writes `baseURL` and PHP writes `baseUrl`. Python and Ruby match each other on both options.

**Limit of this route.** Every row in the table authenticates with a bearer token and nothing else. SigV4, the AWS scheme that signs a request with AWS credentials, is not available through the standard client, whatever base URL it points at. An application that must sign with SigV4 needs the SDK's dedicated Bedrock Mantle client instead, which Python and TypeScript both call `AnthropicBedrockMantle`.